A dashboard that counts Claude API failures can group them under labels like `"authentication_error"` and `"overloaded_error"`, with no lookup table from HTTP numbers to meanings. The Claude API SDKs make this possible because the API's error type string travels on the exception itself. Every subclass of `APIStatusError`, the Python name for the family of HTTP status errors, exposes it as `.type`.

```python
from collections import Counter

failures = Counter()
try:
    client.messages.create(...)
except anthropic.APIStatusError as e:
    failures[e.type] += 1
```